A data analyst named Hana lets Claude work through a cleanup job in her terminal without approving each step. Partway through, one command is blocked, Claude stops, and she knows that the command is one she wants to run.

Claude Code 2.1.347 added a prompt for this moment. When auto mode, one of Claude Code's permission modes, has blocked an action and Claude stops without it, the prompt lets her allow that action. For a command in the terminal, two key sequences answer it:

- `ctrl+x y` always allows the command.
- `ctrl+x o` allows it once.

Hana needs the command only for today's job, so she presses `ctrl+x o`. If it were a step that she expected to repeat every week, `ctrl+x y` would be the choice.